A postdoc has to book shared GPU time and cannot guess how long validating thirty designed binders will take. The binder-gauntlet skill in Anthropic's anthropics/life-sciences repository tells Claude to budget explicitly: time one complex prediction per predictor, then multiply. Its worked figure is for check A1, which re-predicts each binder–target complex with predictors not used in design or scoring. Thirty designs × 2 predictors × 3 seeds comes to about 180 complex predictions, plus the monomer refolds and controls. Running checks A6–A9, which include the specificity panel, binding-dead mutants and full-length-target refolds, on 10 leads roughly doubles that. Part B, the developability profile, takes only CPU-minutes. The postdoc can take the measured time per prediction, scale it by these counts and request GPU hours on that basis.